A prompt of 97,269 tokens turned up in Claude Haiku 5.5 sessions configured to summarize at 90,000. Anthropic recorded it on October 21, 2026, in conversations that grew by 10,000 tokens of filler per user turn. The excess, at most 7,269 tokens, reflects how compaction at a token threshold works on the Messages API: it waits for a request whose full prompt is already at or beyond the trigger, then writes the summary from that prompt with 44 tokens added. The trigger value is therefore no upper bound on prompt size.